Anthropic's Text Completions API expects two turn markers in its prompt: `\n\nHuman:`, which indicates the start of the human input, and `\n\nAssistant:`, which indicates the start of the assistant response. According to the evaluation answers in the Claude Cookbook guide "Retrieval augmented generation" (July 2, 2024), a prompt that is missing these turns results in an API error. A prompt with both markers looks like this:

```
"\n\nHuman: Summarize this article.\n\nAssistant:"
```